# How to finish an `access_policies` value for the Claude Office add-in

`access_policies` is a JSON list of allow and deny statements that decides which features of the Claude Office add-in are available and under what conditions. The access-policies command in Anthropic's claude-for-msft-365-install plugin has Claude build that list with an admin in four steps. The fourth, "Validate and hand off", runs as follows.

1. **Review the array as a table.** Before generating anything, Claude is told to read the finished array back to the admin, laid out by effect, action, resource and identifiers. A statement that turns the add-in off for unlabeled open documents would appear like this:

| effect | action | resource | identifiers |
|---|---|---|---|
| `deny` | `addin.access` | `open_file` | `mip_label_guid` with `exists` set to `false` |

2. **Pass it on.** The array then goes to the plugin's manifest command, `/claude-for-msft-365-install:manifest`, which generates the add-in's manifest XML. The key is named `access_policies`.

3. **Read the build output closely.** The build script refuses a value that isn't valid JSON. A single statement that parses but doesn't fit the statement grammar produces a warning instead of a rejection.

4. **Clear every warning before shipping.** The add-in itself reports unknown action slugs (the feature names in `action`) and a value it cannot parse. A statement that fails the grammar gets no such report: the add-in drops it silently. The check at build time is the only place that catches it, so an ignored warning can leave the admin with a deployed rule that never applies and no sign that anything is wrong.